**Do smaller requests mean a different bill or quota?**

No. Uploading only the new messages on each turn gives smaller requests and a lower, steadier time to first token as a conversation grows, while pricing and rate limits remain what they were. The feature behind this is message threads, in beta on the Claude Messages API. It can be used on four platforms: Claude in Microsoft Foundry, Claude Models on Google Cloud (Anthropic managed), Claude Platform on AWS, and the Claude API.